`RBACRolePermission` is the object that represents an RBAC Role Permission in the Claude API's reference for organization RBAC roles. It is documented on the Permissions page of that reference, alongside List RBAC Role Permissions, the endpoint that lists the permissions an RBAC Role grants through `GET /v1/organizations/rbac_roles/{rbac_role_id}/permissions`.